The operations lead at a real-estate listing writer has one brokerage that wants to use its own cloud bucket. It's a one-time job, so he'd rather click through it than write code.

The Claude Console handles this for Enterprise Frontier Safeguards (EFS), in beta on Claude Platform. As an Organization Admin, he does the following:

1. Open the **Data retention** page and select **Organization** at the top.
2. Under **Storage destinations**, follow **Connect storage**.
3. Select **Use this storage destination exclusively for one of your customers**, and select the brokerage's user profile.
4. At **Create in AWS** (Amazon S3) or **Create in Google Cloud** (Google Cloud Storage), give the brokerage what the step shows.

Steps 3 and 4 are the two extras for a customer's bucket. The brokerage, not the listing company, runs the setup that creates it.